**Keeping a visual after the study session**

*Q: How do I save the chart Claude made? I want it in my notes, and maybe to play with it again next week.*

Hover over the visual in your Claude.ai conversation and options appear. Two of them match what you're after. Copy as image gives you a picture to drop into your notes. Save as Artifact keeps the canvas interactive for later, so a scatter plot with draggable points remains something you can manipulate when you return. Use the image option for your notes and Save as Artifact for next week's session.